**Python example for handling an overload while streaming from the Claude API?**

Put the whole streaming block inside `try`, catch `anthropic.APIStatusError`, and branch on `e.type`. This needs the latest version of the SDK:

```python
client = anthropic.Anthropic()

try:
    with client.messages.stream(
        model="claude-opus-5-6",
        max_tokens=1024,
        messages=[{"role": "user", "content": "Hello, Claude"}],
    ) as stream:
        for text in stream.text_stream:
            print(text, end="", flush=True)
except anthropic.APIStatusError as e:
    if e.type == "overloaded_error":
        print("\nOverloaded:", e.api_message)
    else:
        raise
```

Errors sent after the stream begins arrive as error events, and Python raises all of them as `APIStatusError` with a status of 200 or none, which is why the check uses the type. `e.api_message` holds the API's `error.message` text. The `else: raise` passes along any error you aren't handling here.